`IZoomVideoSDKAudioHelper` is the singleton for audio in the Zoom Video SDK for Windows. The Zoom plugin's Windows guide uses it to show the SDK's 3-step pattern of getting a singleton, implementing the delegate and calling methods. Audio events reach the `IZoomVideoSDKDelegate` subclass in `onUserAudioStatusChanged`:

```cpp
IZoomVideoSDKAudioHelper* audioHelper = sdk->getAudioHelper();

audioHelper->startAudio();
audioHelper->muteAudio(user);
audioHelper->unmuteAudio(user);

void onUserAudioStatusChanged(...) override { }
```